`AsyncAnthropicBedrockMantle` connects the anthropics/commerce-agents `ShoppingAgent` to AWS Bedrock's Mantle endpoint using the standard AWS credential chain. Model ids on this endpoint carry the `anthropic.` prefix. It is the newest of the client classes in the repository's deployment guide, and the packages declare `anthropic>=0.91`, the release that adds it.

```python
from pathlib import Path

from anthropic import AsyncAnthropicBedrockMantle
from shopping_agent import ShoppingAgentConfig
from shopping_agent_runtime import ShoppingAgent

common = dict(backend=your_backend, skills_dir=Path("shopping-agent/skills"))

agent = ShoppingAgent(
    **common,
    config=ShoppingAgentConfig(
        model="anthropic.your-served-model", memory_model="anthropic.claude-haiku-4-5"
    ),
    client=AsyncAnthropicBedrockMantle(aws_region="us-east-1"),
)
```